**Questions about what a Claude Enterprise MCP tunnel hides**

*Is tool data encrypted from the member all the way to the MCP server?*

The tunnel protects traffic between Anthropic and the tunnel stack in your network. A request goes from the member's app to Anthropic, from Anthropic to your proxy over the tunnel client's connection, and from the proxy along a route to the server. The tunnel's TLS session applies to the middle leg only.

*What can Anthropic's content delivery network (CDN) see?*

Between the app and Anthropic, it can read tool arguments and results. Credentials that you send to Anthropic are readable too, for example a token for your MCP server or an OAuth client secret. Between Anthropic and the proxy, a CDN that only forwards or logs traffic can read neither the requests nor the credentials that they carry.

*Could my requests reach a different customer?*

A routing fault cannot deliver them to another customer's proxy, since the TLS session prevents that.

*Which layers protect a request?*

There are three. The tunnel client's outbound TLS connection uses a connect token, so clients without a valid one receive none of the tunnel's requests. The TLS session keeps intermediate systems from reading or changing MCP payloads. OAuth on each server stops traffic that gets that far from using tools without authorization. Anthropic's restriction on tunnel access also shuts out internet callers.

*Are callers inside my network screened?*

The proxy performs no authentication of its caller, so any local process that reaches the proxy can reach your MCP servers.